Health insurance payers receive prior authorization requests from providers and have to judge whether each service is medically necessary under a coverage policy. For payer organizations in Medicare Advantage, Commercial and Medicaid MCO lines, Anthropic's anthropics/healthcare repository on GitHub offers a Claude Code skill that processes these requests and checks them against coverage policies. Its output is limited to draft recommendations that appropriate professionals are required to review, and full responsibility for final decisions stays with the payer. The tool is called the Prior Authorization Review Skill.